A bike-shop owner has spent weeks on a repair-tracking app and is nervous that an AI helper might rearrange it without asking, or add pieces he can never alter again.

In the Bubble AI Agent, the Claude-powered assistant in Bubble's no-code editor, the order is set out plainly: the agent proposes changes, the user approves them, and then the edits are applied. According to the Claude customer case study on Bubble, the agent can access broad editor functionality. That includes the built-in issue checker, which is similar in spirit to a type-checker on source code, and the full range of Bubble components and workflows. With these it can generate complete user interfaces, data schemas and executable logic. All of it is visually editable afterward, so the owner can still change it with Bubble's point-and-click tools.